**Design Note: Moving a Java Document Service to the Non-Beta Files API**

**Context.** Our Java service stores PDFs with the Claude Files API, which holds uploaded files under IDs that messages can reference. The older implementation sent the beta header `files-api-2025-04-14`. With the API out of beta, we will stop sending that header and use `client.files()` from the Anthropic Java SDK, version 2.56.0 or later.

**Packages.** Upload code imports `FileMetadata` and `FileUploadParams` from `com.anthropic.models.files`. Code that composes messages imports `DocumentBlockParam`, the document block type, from a different package, `com.anthropic.models.messages`.

**Upload contract.** One call performs the upload and returns metadata. We persist the ID from `meta.id()` next to our own document record.

```java
import com.anthropic.models.files.FileMetadata;
import com.anthropic.models.files.FileUploadParams;
import java.nio.file.Paths;

FileMetadata meta = client.files().upload(
    FileUploadParams.builder()
        .file(Paths.get("/path/to/doc.pdf"))
        .build());
```

**Expiry reporting.** Some uploads will set an expiry through `expiresInSeconds`, and we read it with `expiresAt()`. The header matters here: a request carrying `files-api-2025-04-14` gets the expiry value back solely for files that have one set. All of our expiry code follows the header-free pattern, in which an empty `Optional` from `expiresAt()` indicates a file with no expiry.

**What we do not claim.** Expiry in the Files API is not a control that guarantees deletion. Our service will describe an expiring file as one that messages can no longer reference successfully after its expiry, and will not present the expiry as proof that the data has been deleted.